**`tools` in an update to an agent that has an `ant__` tool**

`tools` (`Tools` in C# and Go) becomes a required part of an agent update in one Claude Managed Agents (beta) situation: the agent has an existing custom tool, a user-defined tool your application runs, whose name begins with `ant__`. The update is accepted only if it sends `tools` and that name is absent from it. Either rename the tool or remove it, and do so in the very next update to the agent.